Preparing a briefing for a hospital network's board, a risk officer is asked a pointed question: if AI can now inspect software the way a capable intruder does, who gets that ability first, the people attacking or the people defending? One answer comes from Anthropic's account of Project Glasswing, a limited access program it launched in 2026 to give defenders of the world's critical infrastructure a head start on securing their codebases. In an article dated October 6, 2026, Anthropic wrote, "We built Project Glasswing to give defenders that capability first." The capability in question is examining one's own systems as a skilled attacker would, using models with the capabilities of Claude Mythos. In practice that means tracing how code, configuration, and legacy components interact and closing the gaps before someone else exploits them. Comcast and Booz Allen both took part in the program.